# Onboarding Without Vendor Advice in Anthropic's Small-Business Plugin

Anthropic's small-business plugin, published in the GitHub repository anthropics/knowledge-work-plugins, reaches an owner's tools through connectors, which it groups into categories such as accounting ledger, CRM and mail. Its connector neutrality rule, kept in `shared/connector-neutrality.md`, treats connectors in one category as peers and gives onboarding a short instruction: "Ask, never recommend."

Onboarding therefore asks the owner what they use for bookkeeping, for customers and for mail. It does not put forward a vendor of its own choosing, because the owner's tool set decides what gets called.

Some owners will have no tool in a category. In that case the recipe's zero-connector path runs, meaning the work proceeds without a connector, and the plugin names only the category. The rule's sample wording is "when you pick a bookkeeping tool, connect it and this gets deeper." No product name is attached to that sentence.

When the plugin lays out the possibilities for a tool, the sequence is fixed: "We have it, or we connect it, or we fall back." The three options come in that order, are said once, and carry their trade-off in a single line. A gap in the plugin's own coverage is not an opening for advice, since the rule forbids pitching a competing tool on the grounds that the plugin's own is missing.

None of this loosens control over actions. The rule lists approval gates among the things it does not change and states that "neutral does not mean permissive." Whichever vendor's connector the owner has attached, every write still needs the owner's yes.